**When jargon gets cut into pieces**

Father Anselm, who catalogs a monastery library, uses Claude to help draft descriptions full of uncommon bookbinding terms. A volunteer told him that unusual words are "broken up" before a language model reads them, and he worries this is a malfunction.

It is a deliberate design. Models read tokens, which are chunks of text with numerical IDs, and the set of IDs a tokenizer can produce is its vocabulary. Subword tokenizers chop rarer words into pieces so that this vocabulary doesn't have to include as many specialized words. For example, "tokenizer" can be split in two:

```
[ token] [izer]
```

Giving every niche word its own token would call for a huge vocabulary. The practical effect for Father Anselm is that one rare word may count as more than one token, and tokens are the unit in which Claude usage is measured.